Podcast producers using an audio-editing agent on the Claude API often type corrections such as "keep the intro music" while Claude is still running its tools. The developer has been splicing those words into the producer's original request. On models with preserved thinking, where Claude's reasoning is tied to the conversation before it, editing an earlier message can invalidate that reasoning and lead to a 400 error.

The words belong in the user message that returns the tool output. Before sending it, add a text block after the last `tool_result` block.

Two cases are exceptions. If the turn also called a server tool that has no result yet, or if it used programmatic tool calling, that user message must contain only `tool_result` blocks. The producer's text then waits for the next user message.